# Worked example: following a tool input from Claude to run()

Suppose a TypeScript program asks Claude Opus 5.6 about the weather in Paris and London, using the beta tool runner from `@anthropic-ai/sdk`, which executes tools automatically.

```typescript
import Anthropic from "@anthropic-ai/sdk";
import { betaZodTool } from "@anthropic-ai/sdk/helpers/beta/zod";
import { z } from "zod";

const client = new Anthropic();
const getWeather = betaZodTool({
  name: "get_weather",
  description: "Get current weather for a location",
  inputSchema: z.object({ location: z.string().describe("City and state") }),
  run: async ({ location }) => `72°F and sunny in ${location}`,
  eager_input_streaming: true, // accepted as an option from SDK 0.136.0
});

let runner = client.beta.messages.toolRunner({
  model: "claude-opus-5-6",
  max_tokens: 64000,
  tools: [getWeather],
  messages: [{ role: "user", content: "What's the weather in Paris and London?" }],
  stream: true,
});
```

**Step 1: events arrive.** Any text Claude writes shows up in `content_block_delta` events of delta type `text_delta`, read from `event.delta.text`. The arguments for `get_weather` come as `input_json_delta` deltas in `event.delta.partial_json`. Because the tool sets `eager_input_streaming: true`, the fragments reach the program right away. Before SDK 0.136.0 the flag is spread onto the returned tool instead: `{ ...betaZodTool({...}), eager_input_streaming: true }`.

**Step 2: the block closes.** Only now does the SDK parse the accumulated input.

**Step 3: one of three outcomes follows.**

- The input parses and has a string `location`, so it passes the Zod schema and is eligible for `run()`.
- The input parses but `location` is missing or mistyped. The runner does not invoke `run()`.
- The input is not parseable JSON. The runner iteration rejects, and the surrounding `for await` loop throws.

The third outcome is the reason a streaming loop with eager input streaming sits inside a try/catch.